**Q: Writing tests for a streaming Claude agent with eager tool input. What failure modes for bad tool JSON should the suite cover?**

Cover three. Once a tool has `"eager_input_streaming": True`, the Claude API stops validating its input, and the Python SDK's tolerant parser surfaces problems in different places:

1. **Unparseable JSON.** A `ValueError` is raised from the stream iterator, so the guard must wrap the `client.messages.stream(...)` loop.
2. **Input cut off by the token limit.** It parses as a valid partial object and raises nothing. The signal is `stop_reason == "max_tokens"`.
3. **Malformed JSON that still parses.** The result can be a silently truncated or mistyped object, and only validating `block.input` on the `tool_use` block detects it.

Just the first case throws, so a suite that expects exceptions alone misses the other two.